**Q: I'm new to Claude Code plugins. What goes at the top of a command file in the plugin-dev example?**

A block of YAML frontmatter, meaning key-value metadata between two `---` lines. The standard plugin example in the `plugin-structure` skill (`plugin-dev` plugin, repository `anthropics/claude-plugins-official`) prints two command files of its `code-quality` plugin, `commands/lint.md` and `commands/test.md`. Both open with frontmatter containing `name` and `description`, and Markdown instructions follow. `commands/test.md` uses `name: test` and `description: Run test suite with coverage reporting`. The lint file begins this way:

```markdown
---
name: lint
description: Run linting checks on the codebase
---

# Lint Command

Run comprehensive linting checks on the project codebase.
```